In a chat that has its own Claude Desktop window, an MCP App view (a rendered instance of the app's UI) can't leave the conversation, and Claude offers it only the `inline` display mode. Where views can leave, Claude offers both `inline` and `fullscreen`. Since Claude refuses a request for a mode it doesn't offer, a view should look before it displays a button for that mode. The place to look is `availableDisplayModes` in the host context, read here in TypeScript from `app`, the view's MCP Apps SDK `App` instance:

```ts
console.log(app.getHostContext()?.availableDisplayModes);
```